**Worked example: checking a request against the Zoho WorkDrive MCP connector**

Suppose someone wants an AI assistant to carry out this request in Zoho WorkDrive: "Find last month's report, move it into a new folder called Reports, and share that folder." Each part can be checked against what the Claude marketplace listing says about the Zoho WorkDrive MCP connector.

1. **Finding the report.** This part is a search. Searching is among the actions that the connector can perform on files and folders across WorkDrive, along with accessing, organizing, uploading and managing them.
2. **Making the Reports folder.** Creating a folder is possible on one condition: the connector needs the required permissions.
3. **Moving the report.** The same condition covers moving files and folders.
4. **Sharing the folder.** Sharing also depends on the required permissions. The request therefore uses three of the four actions that carry this condition. The fourth, which it does not use, is updating.

The listing's tool list does not map one-to-one onto these steps. The connector lists four tools, named `ZohoMCP_listTools`, `ZohoMCP_getSchema`, `ZohoMCP_getFeatures` and `ZohoMCP_executeTool`, and none is named after searching, creating, moving or sharing.

The result of the check is that every part of the request matches an ability that the listing describes, and that steps 2, 3 and 4 depend on the connector having the required permissions.